**One eval case sits there forever and my watchdog never trips**

*My runner kills any streaming Claude request that goes quiet for a while. Yet a case has been stuck all afternoon, hogging a concurrency slot. How?*

A hung streaming connection isn't necessarily quiet. It can keep emitting keepalives indefinitely, and those defeat any timer based on inactivity. From your watchdog's point of view the stream looks alive.

Add a hard wall-clock ceiling per case: a limit on total elapsed time that ignores whether the stream is sending anything. A ceiling on total case time is the only thing that reliably reclaims the slot. When it fires, fail the case and record it as a timeout.